**Why the exported identity is an email address or a login name**

Some credential methods in Claude Desktop on third-party (3P) carry no identity claims, including a static key, a credential helper, an application default credentials file, in-app AWS sign-in and a named AWS profile. With these, a device managed from the Enterprise Admin Console reports the email address of the user's Claude account, and any other device reports the operating-system login name. Workforce Identity Federation and Google sign-in on Google Cloud's Agent Platform do carry claims, so the provider's identity is reported, normally an email address. The OpenTelemetry export puts the result in `enduser.id`.